**Preflight checklist: restoring a self-hosted Claude Managed Agents backup**

Work through this list before you replace the database of a self-hosted Claude Managed Agents deployment with a backup.

*Materials*

- [ ] The encrypted backup, `cma_server-<old-version>.dump.age`, and its backup key, `cma-backup.agekey`. Both were created when the database was backed up, and you substitute their real paths in the restore commands.
- [ ] The `age` encryption tool, version 1.4.0 or later, which decrypts the backup.
- [ ] The archive and settings of the old release (the release that the backup came from), with idle cleanup turned off.
- [ ] Enough disk space for two databases, since the current one remains until you delete it.
- [ ] On Kubernetes only: a database administrator login that can create, rename and delete databases.

*Safety questions*

- [ ] Was any agent paused, or any sandbox force-stopped, since the backup? A restore lifts pauses made after the backup, and that includes pauses from risk detection. If you cannot answer "no" with certainty, follow the procedure "Keep a pause through a database restore," which returns you to the restore steps.
- [ ] Does the deployment use workload authorization grants? Their credentials can be removed by a restore, so read the rollback rules for grants first.

*Last step before loading*

- [ ] Stop your clients, and stop any workers that you started yourself.

With every box checked, load the backup into a second database, named with a `_restored` suffix, and leave the current database alone during the load. If the load fails, only the second database is affected.